**Am I right that with the Supersei CRM connector I can just tell Claude in ordinary words to dig up stale leads and set follow-ups?**

Yes. According to the Supersei CRM listing in the Claude marketplace, requests are made in plain language and Claude carries them out. For lead work, you can ask it to find leads that have gone quiet and to open the full timeline of any one of them. It can also create or update leads using your custom fields, move a lead between pipeline stages, assign an owner, add a note and schedule a follow-up task. A single conversation might therefore start with finding quiet leads, continue with reading one lead's timeline, and end with a scheduled follow-up task.